**Which TRES Finance report shows impairment recovery?**

Impairment Recovery ($) appears next to Impairment ($), Unrealized Gain/Loss ($), Fair Market Value ($), Cost Basis ($) and Accounting Standard in a TRES Finance export that has just one tab, named raw_data. The dollar sign in those column names indicates fiat values. This export sits in the Reconciliation Reports category of the tres-report-advisor catalog, which belongs to the TRES Finance plugin for Claude Code. Its API type is `REEVALUATION`, and the report's name is Revaluation.